Twenty-two tools, sixteen with the prefix `reader_` and six with the prefix `readwise_`, give Claude access to a user's Reader documents and Readwise highlights. The larger group handles documents, tags, highlights and exports in Reader, while the smaller one handles Readwise highlights and the daily review. Together the two groups form the tool list of the Readwise plugin in the Claude marketplace.